**The HTTP-error fallback clause, named per Anthropic SDK**

`APIStatusError` (Python and Ruby), `APIStatusException` (PHP), `AnthropicServiceException` (Java) and `AnthropicApiException` (C#) fill the same slot in a Claude API error chain. Each is the fallback that follows the not-found (404) and rate-limit (429) clauses and receives the HTTP errors without a clause of their own. TypeScript's fallback is `APIError`, and it goes after the `APIConnectionError` check, because that network class is one of its subclasses.

```php
try {
    // Claude API call
} catch (NotFoundException $e) {
} catch (RateLimitException $e) {
} catch (APIStatusException $e) {
}
```